A map-annotation startup has moved its Claude workload to Claude Models on Google Cloud (Anthropic managed). Its old reporting job called two endpoints, one for tokens and one for dollars, and the developer wants to know which calls survive the move.

Of the two legacy Admin API reports, only `GET /v1/organizations/usage_report/messages` is offered on this platform. `GET /v1/organizations/cost_report` isn't, so the dollar half of the job has to change.

The replacement is the beta Usage and Cost Analytics API, sent to the organization-level base URL with Google Cloud credentials. Each endpoint has its own permission:

| Endpoint | Permission |
| --- | --- |
| `/v1/organizations/analytics/usage` | `usageAnalytics.list` |
| `/v1/organizations/analytics/cost` | `costAnalytics.list` |

`roles/claude.admin` is the only predefined role that grants these permissions, and Admin API keys don't work there.